**Total silence on a Claude Code stream: 180 or 300 seconds**

When a streaming response delivers nothing at all, not even an SSE keep-alive ping, Claude Code aborts it. How soon depends on the connection. A custom `ANTHROPIC_BASE_URL`, a Claude apps gateway session, Claude Platform on AWS, and Amazon Bedrock (after opting in with `CLAUDE_ENABLE_BYTE_WATCHDOG_BEDROCK=1`) each allow 300 seconds by default. The direct Anthropic API allows less, at 180 seconds. These defaults belong to the byte-level watchdog, one of Claude Code's four streaming idle timers.